**Claude Code retries a stalled AWS chain before reporting it**

When the AWS default credential provider chain fails to deliver credentials within the time limit, 60 seconds by default, Claude Code first empties its credential cache and makes another attempt. Only a chain that keeps stalling leads to a visible failure, so a cache clear and retry have already happened by the time you read anything. The error that finally surfaces carries the detail `AWS default-chain credential resolve timed out`.